# Planning a placeholder table for Security posture data

The daily check between your stored Activity Feed attestation activities and the Compliance API's Security posture endpoint needs placeholders: records standing in for what one source lacks. Give them their own table, apart from stored activities.

**Key.** The key depends on the decision-table row that produced the placeholder. Row 10 means the response shows an attestation and every stored activity, if any, is older than `attested_at`. In Python:

```python
def placeholder_key(row, control, attested_at):
    if row == 10:
        return (control, attested_at)
    return (control,)  # rows 9, 11, and 15
```

**Contents for row 10.** Copy them from the response entry and mark the record as having no activity. Keep `status` and `state` writable, since each run that shows the attestation updates both. The comparison reads the record as an `attested` activity at that `attested_at` whose value pairs with its `status`, if any.

**Re-read position.** On a row 10 mismatch, read the feed again from your newest stored activity for the control, or from `attested_at` inclusive when none is stored. An arriving activity whose `created_at` equals that `attested_at` replaces the placeholder; compare them as times, not strings.

**Absence counter.** Two consecutive runs without the attestation resolve a row 10 placeholder. Leave the counter untouched on runs that did not read the organization or that show `not_evaluated`. Keep resolved records, because a returning attestation reopens the same placeholder.

**Review on resolution.** That resolution is flagged for review unless a newer stored activity for the control explains it, an unresolved row 10 mismatch for the control explains it, or both runs show `descriptive`. Recording each run's `status` lets you test the last exception.